**I've used the Claude for Manufacturing plugin for a while. If our profile has a system marked `live` but it isn't reachable in today's session, I'd expect Claude to flag that and show the setup info, unlike with a file-based system. Correct?**

Correct. The plugin's shared reply rules treat this as a separate case from a system listed as `file`. When the plant profile lists a system as `live` and it turns out not to be live in the current session, Claude is told to say that it is not live right now and to give that system's setup row from `../skills/custom-connector/reference/known-systems.md`. The row is given word for word. A `file` system, by comparison, gets no connector setup steps unless you ask how to connect it.